**Q: First time using Claude Tag. Where do I actually start a document review, and where will the results show up?**

Everything happens in Slack. Go to the channel where the review belongs and paste a message that mentions `@Claude` and says what to review and what to check it against. For example:

```text
@Claude review the launch announcement doc against the review checklist, and post one finding per item: met, not met, or unclear, plus the section you based each call on.
```

Claude reads both the documents and the review criteria from the tool connected to that channel, such as Google Drive, Notion, or Confluence. It posts progress in the thread of your message as it works, and the findings land in that same thread.